Code sessions and Code scheduled tasks depend on folders, and in Claude Desktop on third-party (3P) those folders have to be prepared on the new device ahead of an import. They go to identical paths, or to the matching place under the new home folder when that folder's path differs, and the user opens each one in the **Code** tab and clicks **Trust workspace**. Folders that still need this can be prepared afterward, followed by a second import of the same zip file. The import's final screen names them under **Folders with Code sessions not imported yet**.